"Retrieve remote session messages" is an endpoint of the Claude Compliance API, served at `GET /v1/compliance/apps/sessions/remote/{claude_remote_session_id}/messages`. The transcript it returns for a remote session holds user prompts, assistant responses, and tool calls along with their results. Two kinds of content are left out of that transcript: thinking blocks and images.